Seat-based Claude Enterprise plans change what the Usage and Cost Analytics API reports. On such a plan, `GET /v1/organizations/analytics/usage` and `GET /v1/organizations/analytics/cost` each reflect usage credits only. The limit applies equally to the token counts and to the cost amounts, so switching from one endpoint to the other does not widen the view. A spend profile built from these reports is a profile of usage credits.